# Comparing the small-sample methods in the Design plugin's user-research skill

The `user-research` skill, part of the Design plugin in Anthropic's knowledge-work-plugins GitHub repository, gives a best use, a sample size and a duration for each research method it covers. Four of those methods call for 30 participants or fewer.

| Method | Best for | Sample size | Time |
|---|---|---|---|
| User interviews | Deep understanding of needs and motivations | 5-8 | 2-4 weeks |
| Usability testing | Evaluating a specific design or flow | 5-8 | 1-2 weeks |
| Diary studies | Understanding behavior over time | 10-15 | 2-8 weeks |
| Card sorting | Information architecture decisions | 15-30 | 1 week |

User interviews and usability testing share a sample of 5-8 people, so the difference between them lies in purpose and schedule. The skill assigns interviews to learning in depth what users need and what motivates them, over 2-4 weeks. It assigns usability testing to judging one particular design or flow, which takes 1-2 weeks.

Diary studies and card sorting sit at opposite ends of the calendar. A diary study follows how 10-15 participants behave over time and can run from 2 to 8 weeks, the longest upper bound of the four. Card sorting involves more people, 15-30, yet the skill allots it only 1 week, and it supports decisions about information architecture, meaning how content is organized.

Sample size and duration do not rise together in these figures: the method with the most participants is the shortest, while interviews with only 5-8 people can take up to four weeks.